A paralegal keeps one long conversation with Claude going all week, pasting lengthy background into nearly every message, and wonders why his manager says his usage costs more than a colleague's short exchanges. The answer lies in how Claude Enterprise measures consumption. The unit is the token, a small chunk of text that Claude counts both as it reads the input and as it writes its response. What he sends in counts, and so does what comes back. Longer prompts tend to cost more, and longer conversations tend to cost more as well. His colleague, who asks brief questions in short conversations, tends to use fewer tokens. Under a typical Enterprise agreement those tokens are pooled consumption that the organization pays for on top of the per-member platform fee.